**`OTEL_LOG_ASSISTANT_RESPONSES` when unset or `0`**

`OTEL_LOG_ASSISTANT_RESPONSES` decides whether Claude Code includes text in the `response` attribute of its `claude_code.assistant_response` OpenTelemetry event. When the variable is unset, `OTEL_LOG_USER_PROMPTS` takes over, so turning on prompt logging also exports response text. Setting it explicitly to `0` keeps responses redacted while prompt logging is on.

```bash
export OTEL_LOG_USER_PROMPTS=1
export OTEL_LOG_ASSISTANT_RESPONSES=0
```